RileyBot, an AI learning assistant for K-12 students, uses Claude for several features beyond answering questions. Students can upload photos of their work and receive feedback on it. Voice conversations allow natural interaction with the assistant. Inappropriate content is flagged for teacher review, and parents are given visibility into their children's interactions with the AI.